`/custom-theme <name>` in Anthropic's Theme examples plugin applies a backdrop theme to the current Claude Code project, and `/custom-theme off` clears it. Other open sessions of the project that have no choice of their own follow the change at their next turn. The name can be typed as `/custom-theme list` prints it or as the theme's title, in any case. Adding `session` limits the effect to the current session:

```
/custom-theme <name> session
/custom-theme off session
```

With the second of these, the session alone is cleared and the project keeps its theme.